Not every stop in a Claude API conversation is an ending. Sometimes Claude is waiting on a tool call, in which case the application should run the tool and carry on; the response marks this with a `stop_reason` of `tool_use`. At other times, in an agentic flow, the model has paused and can be resumed; the marker for that is `pause_turn`. Both differ from `end_turn`, the value reported when Claude finished its response naturally.